Menu descriptions for a food-delivery marketplace come from two kinds of input: a single dish, or a restaurant's entire menu. The service runs on Amazon Bedrock (bedrock-runtime), and its developer wants small inputs handled by a Haiku model and large ones by a Sonnet model, with the split based on measured size instead of line count.

Token counting suits this routing decision, since it determines a message's input tokens before sending. On Amazon Bedrock (bedrock-runtime), exactly one Sonnet model supports it, Claude Sonnet 4.6, and exactly one Haiku model, Claude Haiku 4.5. The platform's other two supported models are Claude Opus 4.6 and Claude Opus 4.5. Counting there goes through Amazon Bedrock's `CountTokens` API.

The router counts the input, compares the result with a threshold, and picks Claude Haiku 4.5 or Claude Sonnet 4.6. Counts are estimates, so the threshold should leave a small margin.